The Pricing page of Claude Platform, at https://platform.claude.com/docs/en/about-claude/pricing, carries the full price list. Its coverage includes batch discounts, which apply to Batch API requests, and prompt caching rates. A model overview such as the one for Claude Opus 5 shows that model's own prices, for example $5 per million input tokens and $25 per million output tokens, and links to Pricing for the complete list.